**Q: I worded my Claude Code hook's context like a stern system command so it would be obeyed. Instead, Claude showed me the text. Why?**

The framing is the likely cause. In Claude Code, `additionalContext` text that reads as an out-of-band system command can trigger Claude's prompt-injection defenses, and Claude then surfaces the text to you instead of treating it as context.

Write the string as factual statements rather than imperative system instructions. Phrasing such as "The deployment target is production" or "This repo uses `bun test`" reads as project information:

```json
{
  "hookSpecificOutput": {
    "hookEventName": "SessionStart",
    "additionalContext": "The deployment target is production"
  }
}
```